# `allowed_tools` and `settings` alongside settings files (Python Agent SDK)

`allowed_tools` and `settings` are options through which a Python Agent SDK application can pass permission rules in code. Those rules add to the rules found in the loaded user, project and local settings files. Single values behave differently: for most of them, Claude Code takes the value in `settings` over the files. Managed policy settings take precedence over most programmatic options.

```python
from claude_agent_sdk import ClaudeAgentOptions

options = ClaudeAgentOptions(
    setting_sources=["project"],
    allowed_tools=["Read", "Grep"],  # adds to rules in .claude/settings.json
)
```